From a browser on a borrowed computer, a platform engineer changes the effort level of the Claude Code session running on his workstation. The session stays at the same level as before.

He is connected through Remote Control, which links claude.ai/code or the Claude app to a local Claude Code session. Normally, setting the effort level from a connected device, with `/effort` or the device's effort control, makes Claude Code apply it to the session on his machine.

Two conditions are worth checking. If he pinned a level with `CLAUDE_CODE_EFFORT_LEVEL`, the session keeps that level regardless of what the device sends. And picking a level from the effort control requires Claude Code v2.1.234 or later on his machine. In his case the workstation has `CLAUDE_CODE_EFFORT_LEVEL` set, which explains why the remote change had no effect.